**Getting a one-line answer instead of a memo**

To make the visible text of a Claude API response shorter, ask Claude for it. Leave `max_tokens` at a generous value such as 4096, because lowering it only truncates, and state the precise format in the prompt, preferably followed by a sample. A claims adjudication request could end with:

```
Respond with exactly one line and nothing else:
DECISION: <APPROVE|DENY|SUPERVISOR|FRAUD> | AMOUNT: $<n> | REASON: <≤20 words>
Example — DECISION: APPROVE | AMOUNT: $3700 | REASON: covered collision, clean history, within authority.
```

The Claude Cookbook labels this a shaped prompt, in contrast to an open-ended one.